Four platforms let a developer save a model, system prompt and tools as one versioned definition and reuse it across sessions. Two are tied to AWS: Amazon Bedrock and Claude Platform on AWS. The others are the Claude API and Claude Models on Google Cloud (Anthropic managed). Support is in Beta on all four and extends to all models, although some behavior differs on Amazon Bedrock. The feature in question is the agent configuration in Claude Managed Agents.